Independent lookups need not wait in line when Claude makes them from a script. Three regional queries, for example, can be started together with `asyncio.gather` and collected using top-level `await`. This works because the Claude API exposes every tool that permits a code execution caller as an async Python function in Claude's code. The capability belongs to programmatic tool calling, which depends on the code execution tool at `code_execution_20260120` or a newer version.

```python
results = await asyncio.gather(
    query_database({"sql": "<sql>"}),
    query_database({"sql": "<sql>"}),
    query_database({"sql": "<sql>"}),
)
```